**`case _:` in the tool dispatch of a Claude async tool loop**

`case _:` is the fallback branch of the `match call.name:` statement in Anthropic's Python example of an async tool loop on the Claude Messages API. It catches any name other than `run_tests`, `list_packages` and `wait`, and it answers with a failed result so that the call doesn't go unanswered:

```python
case _:
    first_results.append(
        {
            "type": "tool_result",
            "tool_use_id": call.id,
            "content": f"Unknown tool: {call.name}",
            "status": "failed",
        }
    )
```